**Must every Claude file upload specify an expiry?**

*We want reference manuals without a time limit attached. I thought the Java builder required `expiresInSeconds`, so I've been passing the biggest number I could.*

The setting is optional. Omit `expiresInSeconds` and the Claude Files API upload has no expiry. In the Java SDK you can see this on the returned `FileMetadata`: `expiresAt()` returns an `Optional`, and it is empty for a file with no expiry.

```java
FileMetadata manual = client.files().upload(
    FileUploadParams.builder()
        .file(Paths.get("/path/to/doc.pdf"))
        .build());
System.out.println(manual.expiresAt()); // empty
```

The largest allowed value, 7,776,000 seconds, still expires the file after 90 days and can't be changed later, so it doesn't match your goal. Call `client.files()` with no beta header; the Files API is out of beta, and this needs SDK 2.56.0 or later.